**Q: If I give someone Viewer access to my Claude doc, they can only look at it and not save a copy, correct?**

That's not correct. A Viewer can open the artifact and read its comments, and for most shared docs they can also export to Word, PDF, Markdown, HTML, or plain text. This holds for people invited from outside your organization too.

Shared Claude artifacts have three access levels, each building on the one before:

- **Viewer:** opens the artifact, reads comments, and exports most docs.
- **Commenter:** has all Viewer abilities, adds comments, and downloads any files the artifact offers.
- **Editor:** has all Commenter abilities and makes changes.